Claude for Manufacturing, a plugin in Anthropic's claude-plugins-official repository, has a set answer for a customer who asks it to schedule something. Its scheduling document says the honest answer is the content of that file: here is what the run needs, and here is how to trigger it on the customer's side. The plugin ships markdown skills rather than a running process, so it cannot do the scheduling itself.